**A conversation before the first command: applying as an EFS platform on Amazon Bedrock**

Priya was about to apply for her company, which serves Claude to its own customers through Amazon Bedrock, to become an Enterprise Frontier Safeguards (EFS) platform. EFS keeps retained prompts and responses in storage the customer controls. Tomás had her talk it through first.

**Tomás:** Who has said we may apply?

**Priya:** Our Anthropic account team. Is that enough?

**Tomás:** No, permission has to come from the AWS account team too. Is the `ant` CLI signed in?

**Priya:** Yes, to our Anthropic organization, as an Organization Admin.

**Tomás:** That is the level required. And on AWS?

**Priya:** AWS CLI 2.42.0, which is the minimum version. My role's permissions include `sts:GetWebIdentityToken` and `sts:TagGetWebIdentityToken`. The account is for customer traffic, with no EFS for our own traffic and no zero data retention.

**Tomás:** Good, because later steps switch off EFS and Enterprise Data Controls for the account, and that could end zero data retention too. Show me the commands.

```bash
aws iam enable-outbound-web-identity-federation

aws bedrock start-trusted-access-program-account-application \
  --program-identifier anthropic-efs-platform \
  --region us-east-1
```

**Priya:** They run in that order. The first lets AWS confirm to Anthropic that the account is ours. The second starts the application and returns an `applicationToken`. I'll post the link in the team channel and open it tomorrow.

**Tomás:** Do neither. The link counts as a secret, and you have one hour to open it. Put the token at the end of this address, which opens the Verification Portal:

```text
https://portal.anthropic.com/partner-login/aws#applicationToken=<application token>
```